**The advisor (Claude Opus 5.6) gives me a block of encrypted data that I can't read. Can I strip it out before I send the next turn?**

Keep it. In a multi-turn conversation that uses the Claude API advisor tool (beta `advisor-tool-2026-03-01`, which lets the request's model consult a second model), the next turn's `messages` must contain the full `response.content`, with every `advisor_tool_result` block included. With Claude Opus 5.6 as the advisor, that block's `content` has type `advisor_redacted_result` and carries `encrypted_content`, which you cannot read and can only replay. In Python:

```python
messages.append({"role": "assistant", "content": response.content})
messages.append({"role": "user", "content": next_question})
```

The same rule covers plaintext `advisor_result` content, such as the advice that Opus 4.8 returns: append the whole content list without filtering it.